Noor, a project manager, needs to tell her team how long the bulk translation will take and wants a running record of what each stage consumed.

The stress-test prompt in Anthropic's Claude Code Migration Kit, `prompts/03-stress-test.md`, supplies both. Its report ends with an estimated duration for the translation fan-out, in wall-clock and active-attention minutes, derived from the manifest size and the pilot's per-file timings. It also appends one timestamped line to `migration/cost-log.tsv`, creating the file if absent with this header:

```
step\ttimestamp\twall_clock_min\ttokens\tsubagents\tmodel
```

Values are plain and tab-separated, with no `key=` prefixes, and `unknown` stands in where a real value isn't available. A valid row looks like this, though the step number and values vary:

```
3	2026-06-11T14:02Z	21	2035336	35	claude-sonnet-4-6
```